Before she converts recordings of her school's online music lessons, Priya wants to confirm how many samples per second they contain and whether they hold one channel or two. She would rather have the program report this than guess.

Two methods on the `AudioRawData` object, which the Zoom Video SDK for Windows passes to its raw audio callbacks, answer the question. `GetSampleRate()` returns an `unsigned int` sample rate, usually 32000. `GetChannelNum()` also returns an `unsigned int`, where 1 means mono and 2 means stereo. The example code in the Zoom plugin's raw audio capture guide, in Anthropic's knowledge-work-plugins repository, logs both values on the first callback:

```cpp
unsigned int sampleRate = data->GetSampleRate();
unsigned int channels = data->GetChannelNum();

if (m_sampleCount == 0) {
    std::cout << "Audio format: " << sampleRate << " Hz, " 
              << channels << " channel(s)" << std::endl;
}
```

The channel count tells her whether FFmpeg needs `-ac 1` or `-ac 2`.